**Q: Nobody on our team writes code. Can we still get a Slack channel set up in Claude Tag?**

You can. A channel counts as set up once Claude Tag holds a settings record for it, and two routes need no API call. A person can set the channel up in claude.ai. Alternatively, the channel is set up the first time Claude is used in it, which usually happens when someone adds Claude to the channel in Slack. The programmatic route, Set Up Slack Channel, is a third option, part of the Claude Tag API beta for Claude Enterprise organizations only. A channel set up by any of these routes has an `slch_` ID and appears in the API's lists.